`context_management`, `stop_sequences`, `output_config.format`, and a `tool_choice` of type `any` or `tool` must all be absent from an on-demand compaction request. That request is the Claude API beta call (header `compact-2026-09-04`) carrying `"compaction": {"type": "summarize"}`. The reasons differ. `context_management` cannot share one request with on-demand compaction. The other three are output controls that would accomplish nothing during summarization, and the API rejects them. SDK spellings vary: Java and PHP use `contextManagement`, `stopSequences`, `outputConfig.format` and `toolChoice`, and Ruby writes `output_config.format_`.